Perhaps you've built up knowledge in a project on claude.ai and now want Claude to use it during Cowork sessions on your computer. You can give the Cowork project access to that knowledge without moving the original or combining the two, since the claude.ai project remains in your Claude account as before. The way to do it is to link the claude.ai project into the Cowork project.